A cooking instructor shares recorded Zoom lessons and wants viewers to sign up first, answer a few questions, and appear on a list she can manage. Zoom Cloud Recording calls these people recording registrants. Her web developer needs the granular OAuth scopes, the per-endpoint permission names, for five calls.

The granular scopes reference in the partner-built Zoom plugin (Anthropic's knowledge-work-plugins repository) lists them as follows:

```
cloud_recording:write:recording_registrant       create a registrant
cloud_recording:read:list_recording_registrants  list registrants
cloud_recording:update:registrant_status         update a status
cloud_recording:read:registration_questions      get questions
cloud_recording:update:registration_questions    update questions
```

All five also have `:admin` and `:master` variants, for instance `cloud_recording:update:registrant_status:admin`. Creating a registrant is the only `write` action in the set, while changing a registrant's status or the questions uses `update`. The sign-up form maps to the create and get-questions scopes, and her management page to the other three.